**Q: I saw a Code with Claude talk listed with "custom DSL" in the title. What was it actually about?**

That is the session titled "Making agentic workflows trustworthy and verifiable with a custom DSL," listed on claude.com among the London Code with Claude sessions under the "ldn-ext" label. Its subject was the system design of an agentic research assistant, which the listing describes as "built unconventionally." DSL stands for domain-specific language, meaning a programming language made for one narrow purpose. In this system, the assistant's plans are written in such a language. The listing describes the design as three parts: a component that outputs the plan, a component that interprets it, and a set of models that execute the concrete tasks. The session page offers a recording to watch.